# `image.py` and `formatters.py` in computer-use-best-practices

`computer_use/image.py`, part of the computer-use-best-practices project in anthropics/claude-quickstarts, provides `target_image_size`, JPEG encoding and a size sanity check. It ports the API's reference resize so that click coordinates stay accurate. `computer_use/formatters.py` implements cache-aware screenshot pruning, which replaces older screenshots with placeholder text, and it has two strategies named interval and simple.

```
computer_use/
  image.py              target_image_size + JPEG encode + size sanity check
  formatters.py         cache-aware screenshot pruning (interval/simple)
```